Field inspectors using a building-maintenance app attach full-resolution photos to a long-running chat with Claude. Short sessions work, but once many pictures pile up, the Claude API rejects the call with HTTP 413.

This status is Request Too Large, and its error type is `request_too_large`. The Claude API returns it when the request body exceeds the maximum size or when image data is too large. It is not retryable, so the app has to send less.

There are three ways to reduce the input: truncate the conversation history, compress or resize images, or split large documents into chunks. For this app, resizing photos before sending and dropping older turns address the growth directly. If inspectors later attach long equipment manuals, splitting those into chunks is the matching remedy.